# Change request: stop installing the vendor Go module through `packages`

**Affected system.** A Claude Managed Agents (beta) cloud environment with `limited` networking, defined with the Python SDK.

**Problem.** The `packages` field installs software before the agent uses the sandbox. We listed a Go module from `go.example.com` there. That host is outside Anthropic's list of well-known public module hosts, so the module depends on `GOPRIVATE` or `GONOSUMDB`, and Go modules in `packages` install before the agent can set either. Such modules belong in the session.

**Proposed environment.**

```python
environment = client.beta.environments.create(
    name="go-service",
    config={
        "type": "cloud",
        "packages": {"go": ["golang.org/x/tools/cmd/goimports@latest"]},
        "networking": {
            "type": "limited",
            "allowed_hosts": ["go.example.com"],
            "allow_package_managers": True,
        },
    },
)
```

**Notes for reviewers.**

1. The host entry is a plain hostname. Entries may also be wildcards like `*.example.com`, but never carry a scheme, port or path. Our Go tooling calls the field `AllowedHosts`, as C# does; Java and PHP use `allowedHosts`. If a second host stores the module's code, it needs an entry too.
2. Each session must run `go env -w GOPRIVATE=go.example.com` ahead of the fetch, with commas between hosts if more are added. This turns off verification against `sum.golang.org`, which we accept only because we trust the host.
3. `allow_package_managers` stays `true`. It defaults to `false`, and because `packages` is still present the API would return a 400 error without it, even with registry hosts listed.
4. `allow_mcp_servers` keeps its `false` default. If this agent or one it can delegate to later declares an MCP server on an unlisted host, session creation will fail with a 400 error.